**Q: My Claude Code mod calls `$.model.complete` over and over with the same long system text. I assumed mods can't use prompt caching. Is that still so?**

That assumption is out of date. Claude Code 2.1.292, released October 6, 2026, added prompt caching to `$.model.complete` for mods. With that change, both `prompt` and `system` take blocks of text. Putting `cache: true` on a block caches the request up to that block. The flag therefore marks a point in the request: what gets cached is the request up to the marked block. In your case, pass the long, repeated system text as a block in `system` and set `cache: true` on it. The mod has to run on Claude Code 2.1.292 or later for this to be available.